**Which cookies store preferences on Anthropic websites**

Site preferences count as basic functionality for Anthropic, so the four first-party cookies that serve this purpose sit in the Necessary category, which a visitor cannot refuse. They share a 1-year lifespan and differ by domain. On claude.ai alone there is `user-sidebar-visible-on-load`. Both anthropic.com and claude.ai carry `console-sidebar-expanded` and `lastActiveOrg`. Those two domains plus console.anthropic.com carry `CH-prefers-color-scheme`.